A security architect at a bank is reviewing an agent that will read paperwork sent in by prospective clients. Those files come from outside, so he asks which parts of the system actually see them and what those parts can do.

The KYC Screener managed-agent template in Anthropic's `anthropics/financial-services` repository starts from the position that onboarding documents are untrusted, and it splits the work into three isolated tiers:

- `doc-reader` touches the untrusted documents.
- `rules-engine` / Orchestrator does not touch them.
- `escalator`, the Write-holder, does not touch them either.

Only `doc-reader` has contact with the outside files, and it holds just `Read` and `Grep`, with no connectors. The read-only screening connector belongs to the `rules-engine` / Orchestrator tier, and `Write` and `Edit` belong to `escalator`. For his review, this means that the tier exposed to untrusted content can neither write files nor reach the screening connector.